Product launch animations, feature explainers, animated UI (user interface) demos and brand assets are the examples that one Claude marketplace listing gives for what its plugin can create. All of them fall under the purpose that the listing states, which is to design and edit motion graphics and visual assets. The plugin described this way is Stewdio.